The connector toggle in a Claude chat controls whether Claude can use that connector in the current conversation. A connector is a link to an outside app or service, and once connected it's available in conversations on the web, desktop and mobile. To reach the toggle in a new or existing chat, select **+** in the message box and find the connector under **Connectors** or **Plugins**. If the toggle is off, turning it on lets Claude use the connector in that chat.